# Deleting a Vault Credential in the Claude API

In the Claude API, a credential is stored inside a vault, and the beta Delete a Credential endpoint removes one credential from its vault. The request uses the HTTP DELETE method on a path that names both objects:

```
DELETE /v1/vaults/{vault_id}/credentials/{credential_id}
```

## Path parameters

Both placeholders in the path are strings. The first, `vault_id`, identifies the vault that contains the credential. The second, `credential_id`, is the unique identifier of the credential to delete. Because the path nests the credential under its vault, a caller needs both values to build the URL.

## Headers

Three optional headers are defined for this endpoint:

| Header | Type |
|---|---|
| `anthropic-version` | string |
| `anthropic-beta` | array of AnthropicBeta values |
| `anthropic-workspace-id` | string |

Only `anthropic-beta` is an array. The other two carry a single string each.

## Return value

The endpoint answers with a `BetaManagedAgentsDeletedCredential` object, which confirms the deletion. The object has three fields: `type`, `vault_credential_id` and `id`, the last of which is deprecated in favor of `vault_credential_id`. Its `type` field holds the value `"vault_credential_deleted"`. The word order differs between the two names: the object type ends in `DeletedCredential`, while the `type` string ends in `credential_deleted`.